The platform lead handoff for Claude Code in Claude Enterprise has two parts: the list of groups getting Claude Code, and what each group's code touches. The admin brings both to the platform lead when granting access. The work is divided between them, with the admin deciding which groups get Claude Code and the platform lead configuring, through Claude Code managed settings, which files, commands and network destinations it can reach for each group.